**Q: I manage a sales team, and a colleague told me Attention saves each rep something like ten hours a week. Did I hear that right?**

Yes. Anthropic's case study on Attention, the AI sales platform that uses Claude as its reasoning engine, reports 10+ hours per week saved per rep on manual tasks. It gives a second figure for how much of the work is covered: 90% of post-call administrative work was handled automatically. Post-call work here means jobs like updating CRM fields, writing follow-up emails and logging notes. On quality, the case study says Attention's customers described the accuracy of the automated work as near-human, so that description is the customers' own characterization.